**Missing videos after joining a Zoom web session late**

Someone who enters a Zoom Video SDK for Web session that is already under way will not automatically see the videos of people who were there first. The app renders them itself: after the join it pauses for 500 ms, walks the list from `client.getAllUser()`, and calls `stream.attachVideo()` for each user with `bVideoOn` set whose `userId` differs from `client.getCurrentUserInfo().userId`. The Zoom plugin's video-sdk/web skill (Anthropic's knowledge-work-plugins repository) names this routine `renderExistingVideos`.

```javascript
await new Promise(resolve => setTimeout(resolve, 500));
const currentUserId = client.getCurrentUserInfo().userId;
for (const user of client.getAllUser()) {
  if (user.bVideoOn && user.userId !== currentUserId) {
    const element = await stream.attachVideo(user.userId, VideoQuality.Video_360P);
    document.getElementById(`video-${user.userId}`).appendChild(element);
  }
}
```